Moving the tool workspaces of Claude Managed Agents onto your machines is a first step, called self-hosted sandboxes, and it leaves Anthropic running both the model and the service. A second step moves the service as well, meaning the API, the agent loop, and the stored agents, sessions, and session history. Taking it also opens a choice that neither cloud sandboxes nor self-hosted sandboxes offer, which is running the model at a provider other than Anthropic. That fuller arrangement is self-hosted Managed Agents.